Moving an application from Amazon Bedrock to Microsoft Foundry changes how widely its cached Claude prompt prefixes are shared. Bedrock, like Claude Models on Google Cloud (Google managed), separates prompt caches only by organization. Foundry belongs with the Claude API and Claude Platform on AWS, where each workspace has to build a separate cache. This narrower rule is called workspace isolation. Organization isolation applies in both groups, so different organizations with identical prompts still never share a cache.